An associate has limited research time this quarter and a boss who will ask both which stocks to study first and how they were chosen. The final step of the idea-generation skill in Anthropic's anthropics/financial-services repository defines four deliverables:

- A shortlist of 5-10 ideas with one-page summaries
- The screening criteria and methodology, documented
- A comparison table across all ideas
- A prioritized list of which ideas to research first

The prioritized list answers the boss's first question, and the documented criteria and methodology answer the second. The comparison table lets the associate view every idea side by side. The ranking concerns research order, and the repository's README says its agents do not make investment recommendations and stage every output for human sign-off.